Turning down an organization's spend limit increase request uses POST `/v1/organizations/spend_limit_increase_requests/{spend_limit_increase_request_id}/deny`. The Anthropic Go SDK returns the result as a `*anthropic.SpendLimitIncreaseRequest`, whereas approving a request through `Approve` yields a separate type, `*anthropic.OrganizationSpendLimitIncreaseRequestApproveResponse`. Go code that handles both outcomes therefore deals with two different return types. The denial method is `client.Organization.SpendLimits.IncreaseRequests.Deny`.

```go
// client is the SDK client, ctx is a context.Context, requestID is a string
var body anthropic.OrganizationSpendLimitIncreaseRequestDenyParams
denied, err := client.Organization.SpendLimits.IncreaseRequests.Deny(ctx, requestID, body)
// denied is a *anthropic.SpendLimitIncreaseRequest
```